**Code review: a Rust service that sends charts to Claude**

The pull request adds a service built on the Anthropic Rust SDK (beta). It fetches OAuth tokens with the `oauth2` crate, reads a chart from disk and asks Claude Opus 5.6 (`Model::ClaudeOpus5_6`) about it.

**Comment 1: token requests may follow redirects.** The submitted token client is:

```rust
let http = reqwest::Client::builder().build()?;
```

Token requests carry the client secret. Disable redirects so that the secret is not sent on to another address:

```rust
let http = reqwest::Client::builder()
    .redirect(redirect::Policy::none())
    .build()?;
```

**Comment 2: the token lifetime is dropped.** The async function passed to `credentials()` fetches `token` through `exchange_client_credentials()` and returns a bare `AccessToken`. That is allowed, since a lifetime is optional, but pass it along when one is reported:

```rust
let access_token = AccessToken::new(token.access_token().secret());
anyhow::Ok(match token.expires_in() {
    Some(lifetime) => access_token.expires_in(lifetime),
    None => access_token,
})
```

**Comment 3: unnecessary encoding.** The chart is base64-encoded by hand for `ImageBlockParam::from_base64`. Since the file is already in memory as bytes, `ImageBlockParam::from_bytes(chart, Base64ImageSourceMediaType::Png)` fits directly. The SDK also offers `ImageBlockParam::from_url` for a URL and `DocumentBlockParam::from_file_id` for an uploaded file.

**Comment 4: request settings approved.** The system prompt, adaptive thinking and effort are set correctly on the builder, where `question` is the user message:

```rust
let params = MessageCreateParams::builder()
    .model(Model::ClaudeOpus5_6)
    .max_tokens(1024)
    .messages([question])
    .system("Be brief.")
    .thinking(ThinkingConfigAdaptive::new())
    .output_config(OutputConfig::new().effort(EffortLevel::High))
    .build();
```

**Comment 5: thinking is never read.** The handler calls `message.text()`, which yields the reply's text. To log thinking, loop over `&message.content`, match `ContentBlock::Thinking(block)`, read `block.thinking`, and end the match with `_ => {}`.